# Briefing: Giving Claude Tasks in Voice Mode (Beta)

**What was announced.** Anthropic's Claude changelog carried an entry dated December 11, 2026, titled "Give Claude tasks in voice mode." The entry was marked Beta and filed under the Voice feature of the Claude product, for both Individual and Team account types.

**What the feature does.** Voice mode is the way of using Claude by speaking to it in a chat. With this beta, a person in voice mode can ask Claude to make or update documents, presentations and spreadsheets. Anthropic's examples of such tasks are making a presentation, writing a document and updating a spreadsheet. The person can keep talking while Claude works on the request.

**Which plans have it.** Four plans are included in the beta:

- Pro
- Max
- Ultra
- Team

Tasks given this way count toward the user's usage limits, so a presentation requested aloud draws on those limits.

**Where it runs.** Anthropic lists these places where the beta is available:

- Claude for iOS and Android
- Claude Desktop
- The web
- CarPlay

**Status.** As of the December 11, 2026 entry, the capability is a beta on each of those plans and in each of those places. A Max subscriber using Claude Desktop and a Team member using CarPlay are both using the beta, and the tasks of each count toward that person's usage limits.